Review, testing, and approval of code stayed with people, and code was shipped only after those steps, while a model carried out the complex tasks themselves. This division of labor was how Yoav Orlev's team at Base44, the vibe-coding platform, worked as of Anthropic's customer story of July 15, 2026, with Claude Fable 5 as the model doing the execution.